An accounting practice gives staff time off in return for hours spent on Claude courses. A developer plans to estimate those hours by polling each person's record and watching the last-modified time advance.

The Admin API's Claude Academy enrollments, listed at `GET /v1/organizations/academy/enrollments`, can't support that estimate. They contain no time spent, no lesson progress, no scores and no quiz attempts. The `updated_at` field is no substitute: a member can work through lesson after lesson while it stays put, because lesson activity moves it only when the status changes. An accountant who studies every evening could show the same `updated_at` for as long as `status.type` remains `in_progress`.

What the records do show is the status, the completion time when known, and `badge_issued_at`. The practice could tie its reward to a `completed` status, or collect study hours somewhere else.